Someone who wants to raise rate limits or the spend cap from the Claude Console on Claude Platform on AWS must hold the Console's Admin role. That person also needs two IAM actions, `CreateAccountRateLimitIncreaseRequest` and `ListAccountRateLimitIncreaseRequests`. The role and both actions are the prerequisites for the button on the Rate limits page, which on this platform is labeled **Request higher limits** and handles both kinds of increase.